**Deciding trust from an MCP server's status**

Given a status record for an MCP server, a TypeScript Agent SDK application should not judge trust by the registered name. What singles out the application's own in-process server is the origin value `sdk`, which no other server reports. Origins the code doesn't recognize fall into the same group as every non-`sdk` origin. The field carrying this origin is the optional `source` on `McpServerStatus`, present from Agent SDK v0.3.274 and sharing its values with `McpServerProvenance.source`.

```typescript
function ownServers(list: McpServerStatus[]) {
  return list.filter((s) => s.source === "sdk");
}
```